**Q: Checking my understanding of the beta Messages API browser toolset: to tick a checkbox with `form_input`, I give it true or false rather than text?**

Correct. The `form_input` browser tool in Anthropic's beta Messages API sets the value of a form element, and for checkboxes that value is a boolean. The tool covers four kinds of element: input, textarea, select and checkbox. For a select, you supply either an option value or the option's text. The call appears as a `BetaBrowserFormInputToolUseBlock`, with `name: "form_input"`, `toolset_name: "browser"` and an input of type `BetaBrowserFormInputInput`. File-input elements have a tool of their own, `file_upload`, which sets them to one or more files.